`Can only use --worktree in a git repository` is a Claude Code error that reports two conditions holding together. The directory where you passed `--worktree` isn't a git checkout, and no `WorktreeCreate` hook is active. The `--worktree` flag creates a worktree, a separate working directory for an isolated session, and it uses git by default. A `WorktreeCreate` hook replaces that git behavior with custom creation logic for systems such as SVN, Perforce or Mercurial.